Lena teaches a workshop on connecting AI applications to outside tools, and a student asks who speaks first on the wire and what each side is allowed to send. She wants an answer short enough for a whiteboard.

In the Model Context Protocol (MCP) specification, revision 2026-07-28, every interaction begins with the client. The roles divide this way:

- The **client** sends JSON-RPC requests and notifications.
- The **server** answers each request with a JSON-RPC response, which is either a result or an error. Before that response, the server may optionally send notifications scoped to the same request.

Lena draws two columns and starts every example arrow from the client's side. When the student asks about messages that arrive from the server before the answer, she labels them as notifications tied to the client's request, which precede the final result or error.